The Agent Battle bot server in anthropics/cwc-workshops accepts eight Minecraft actions through `POST /action`. The action goes in the request's `name` field and its arguments in `args`; a question mark below marks an optional argument.

| Action | Args |
|---|---|
| `mine_block` | `{name, max?}` |
| `craft_item` | `{name, count?}` |
| `smelt` | `{input, fuel, count?}` |
| `go_near` | `{block_name?, entity_name?, pos?}` |
| `place_block` | `{name, against?}` |
| `equip` | `{name, destination?}` |
| `drop` | `{name, count?}` |
| `chat` | `{text}` |